A site reliability engineer's script prints only "request failed" when taking someone out of a group goes wrong, so the administrators who run it cannot tell one failure from another. The script calls Remove RBAC Group Member, a Claude API endpoint in the RBAC Groups API, which is for Claude Enterprise organizations only.

The place to look is the response body. This endpoint's own error codes arrive as the value of `error.details.error_code`. There are three: `rbac_group_grants_owner_access` and `rbac_group_owner_access_unconfirmed` with HTTP status 400, and `sandbox_egress_restricted` with HTTP status 403. The script should print that value alongside the status. It also needs a fallback branch, since this endpoint, like any method, can return the Claude API's general HTTP errors as well.